**Why `max_words` is a string**

In the summarize example from the `build-mcp-server` skill (`mcp-server-dev` plugin), a word limit is declared as `max_words: str = "100"` and not as an integer. Numbers, booleans and objects cannot be passed as arguments here, and a handler that needs another type converts the string itself. That handler is limited to assembling a message and must not cause side effects. What it returns is a `messages[]` array, where embedded resources and images may appear alongside text. These are the three constraints on Model Context Protocol (MCP) prompts, the user-selected message templates.